Once trials with named testers are finished, customers still can't link until you take further steps. An organization Admin, working with an app already set up for the feature, proves the domain and publishes the app. A review by Anthropic follows, unless the organization is one that Anthropic invoices for API usage, in which case it is skipped. That is the release path for Linked billing apps, in beta under Claude Platform OAuth.